Adding a Google Cloud KMS key to Claude Platform as a customer-managed encryption key (CMEK), then attaching it, can be done by hand or by script. Manual setup happens in the Claude Console, while automation goes through the Admin API. If you use Claude Models on Google Cloud (Anthropic managed), the procedure to follow is the Claude Platform one rather than the Claude Enterprise one.